A platform engineer's team already runs on Google Cloud, and he would rather not add a vendor for an internal Agent Battle session from anthropics/cwc-workshops. The event server runs on Google Cloud Run, its hosting option B:

```bash
gcloud run deploy agent-battle \
  --source . \
  --region asia-northeast1 \
  --allow-unauthenticated \
  --min-instances 1 --max-instances 1 \
  --set-env-vars WORKSHOP_KEY=$(openssl rand -hex 16),MC_SEED=611578087908456433,EVENT_NAME="Agent Battle — Tokyo" \
  --set-env-vars ADMIN_KEY=$(openssl rand -hex 16)
gcloud run services update agent-battle --region asia-northeast1 \
  --set-env-vars PUBLIC_URL=https://<printed-url>
```

The second command sets `PUBLIC_URL` to the URL that the first one prints, and both generated keys need saving. Two precautions apply. Board state is held in memory and on local disk, so minimum and maximum instances stay at 1. Cloud Run has no persistent disk, so the admin panel's **Download backup** button is his safety net for the leaderboard.